`session idle after end_turn ...; stopping` is the log line that appears in the claude-quickstarts self-hosted sandbox poller demos 60 seconds after the agent finishes, and the container then exits. A poller, the host process started by `start.sh`, serves one Managed Agents session at a time. The `ant` CLI stops a work item when `on-work.sh` returns, so the script stays attached to the container. Concurrent sessions require running more `start.sh` processes.